"Coming back" in `/math-proof:siege`, a skill of Anthropic's math-proof plugin, is the judge's return to an earlier proved goal after a raised, more ambitious goal did not yield. The judge re-states the earlier goal in the claims ledger as a "PROVED: [GOAL] …" line citing its earlier entry as "entry N" or "#N", placed after any other [GOAL] line so that it is the newest. Below it, the certifications are re-stated as [AUDIT] lines, each naming its verify query's locator and citing the new line's number. One suffices when the re-stated goal cites the earlier entry; otherwise two, from separate queries, are needed.